# Troubleshooting: obstacles to deleting a consumer Claude account

This entry covers Anthropic's consumer plans, such as Claude Free, Pro and Max, where deletion normally happens through "Delete Account" under Settings > Account and is permanent.

**"I cancelled my subscription today. Can I delete the account now?"**
Not until the subscription has lapsed. With a paid Pro or Max plan, cancelling in the Billing settings is only the first step. You then wait for the end of the current subscription period, and after that you can proceed with deletion. If you have not cancelled yet, begin there.

**"My account shows a note about contacting the team."**
Certain scenarios call for contacting Anthropic's team to have the account deleted, and the account itself notes when yours is one of them. In that case, contact the team for the deletion.

**"My email address is tied to more than one Claude account."**
Be explicit when you make the deletion request. A person with multiple accounts associated with the same email address needs to specify which of those accounts should be deleted.

**"I use Claude inside Poe or Slack."**
The request goes to the provider of that service. When access to Claude comes through a third-party service, such as Slack or Quora's Poe, account deletion has to be requested through that third-party service provider.